**A valid organization ID that keeps returning 404 for settings**

When an organization ID is known to be good and its settings request still comes back as a 404 `not_found_error`, the ID is not the problem. In the Claude Compliance API this pattern means that your parent organization does not have the settings endpoint, `GET /v1/compliance/organizations/{organization_id}/settings`, enabled. Your Anthropic representative is the person to contact about it. An ID counts as known-good once you have verified it against List organizations.